**Why your organization's allow rules apply next to yours**

Writing your own allow rules in Claude Code doesn't displace the ones that your organization deploys through managed settings. Both sets stay active, because `permissions.allow` entries from the different scopes are combined into one list. The organization does have a way to narrow your side of that list. When some of your personal rules seem not to count, check whether it has set `allowManagedPermissionRulesOnly`, the key that restricts which of your own rules Claude Code applies.